**I'm a little nervous about this. If I ask Claude in our Slack channel to pull something from my Drive, does the answer just show up for the whole team before I see it?**

That depends on the mode you pick. When Claude Tag uses your personal connectors, meaning the tools connected to your own Claude account, you decide how the information is surfaced. In review mode, you see each response before it posts to the channel. In auto mode, the response posts automatically unless Claude determines there is sensitive content that needs your review. In Anthropic's example, a user named Priya uses auto mode for a plan that isn't sensitive and can switch to review mode for a document she'd rather check first.